**Brand new to the Anthropic gem. From an empty Ruby file, what are the steps to get Claude answering with my tools?**

Load the SDK, create a client, define the tools, start the beta tool runner and read its messages. This script gives Claude Opus 5.6 two tools:

```ruby
require "anthropic"

client = Anthropic::Client.new

class GetWeatherInput < Anthropic::BaseModel
  required :location, String, doc: "The city and state, e.g. San Francisco, CA"
end

class GetWeather < Anthropic::BaseTool
  doc "Get the current weather in a given location"
  input_schema GetWeatherInput

  def call(input)
    JSON.generate({temperature: "20°C", condition: "Sunny"})
  end
end

class CalculateSumInput < Anthropic::BaseModel
  required :a, Integer, doc: "First number"
  required :b, Integer, doc: "Second number"
end

class CalculateSum < Anthropic::BaseTool
  doc "Add two numbers together"
  input_schema CalculateSumInput

  def call(input)
    (input.a + input.b).to_s
  end
end

runner = client.beta.messages.tool_runner(
  model: Anthropic::Model::CLAUDE_OPUS_5_6,
  max_tokens: 1024,
  tools: [GetWeather.new, CalculateSum.new],
  messages: [{role: "user", content: "How warm is Madrid, and what's 8 + 34?"}]
)

runner.each_message do |message|
  message.content.each do |block|
    puts block.text if block.is_a?(Anthropic::Beta::BetaTextBlock)
  end
end
```

The runner executes tools when Claude requests them and sends the results back. `each_message` yields Claude's messages, and the `Anthropic::Beta::BetaTextBlock` check limits printing to text blocks.